`OfAgentToolset20260401` is the variant of `anthropic.BetaAgentNewParamsToolUnion` that gives a Claude Managed Agents agent the agent toolset in the Anthropic Go SDK. It holds a pointer to `anthropic.BetaManagedAgentsAgentToolset20260401Params`. Within that struct, `DefaultConfig` carries toolset defaults such as the permission policy, and `Configs` carries settings for individual tools. The entry belongs in `Tools` when calling `client.Beta.Agents.New`. The `auto` policy shown needs Go SDK 1.72.0 or later.

```go
Tools: []anthropic.BetaAgentNewParamsToolUnion{{
    OfAgentToolset20260401: &anthropic.BetaManagedAgentsAgentToolset20260401Params{
        DefaultConfig: anthropic.BetaManagedAgentsAgentToolsetDefaultConfigParams{
            PermissionPolicy: anthropic.BetaManagedAgentsAgentToolsetDefaultConfigParamsPermissionPolicyUnion{
                OfAuto: &anthropic.BetaManagedAgentsAutoPolicyParam{},
            },
        },
        Configs: []anthropic.BetaManagedAgentsAgentToolConfigParamsUnion{
            {OfWebFetch: &anthropic.BetaManagedAgentsWebFetchToolConfigParams{Enabled: anthropic.Bool(false)}},
            {OfWebSearch: &anthropic.BetaManagedAgentsWebSearchToolConfigParams{Enabled: anthropic.Bool(false)}},
        },
    },
}},
```